A feature that works on one cloud's Claude platform may be missing, or may arrive at a different time, on another, because availability varies by platform. What AWS, Google Cloud, and Microsoft Azure offer through their cloud platform APIs is integration with the provider's own billing and IAM. Direct access to the latest Claude models and features, together with billing and support from Anthropic, is what comes with the first-party Claude API.